**Q: I've written plenty of Zoom integrations but never touched phone administration. Which classic scope carries the policy, role and bulk-user APIs?**

Those are associated with `phone:write:admin`. The Zoom plugin's classic scopes reference (`partner-built/zoom-plugin` in `anthropics/knowledge-work-plugins`) lists "Update phone account settings", "Update user policy", "Update group policy" and "Batch add users" under it. Role APIs include "Update a phone role", "Add members to roles", "Delete members in a role", "Add phone role targets" and "Delete phone role targets". The same scope covers APIs for managing setting templates, alert settings, external contacts and directory backup routing rules, such as "Add a setting template", "Update an alert setting", "Add an external contact" and "Add directory backup routing rule".